**How a bootstrap endpoint identifies an Office agents user**

Before returning per-user configuration, such as a custom OpenTelemetry collector, an organization's bootstrap endpoint (the JSON endpoint the Office agents add-in calls at startup) can authenticate the caller. The add-in makes this possible by sending the user's Entra ID token as a Bearer authorization header, provided that a token was acquired. In direct provider deployments on Microsoft Office (Amazon Bedrock, Google Vertex AI, or a gateway), the endpoint's address comes from either the Entra claim `extn.bootstrap_url` or the manifest URL parameter `bootstrap_url`.